**Q: I use Claude to help write my Claude API integration. Is there a short API reference I can hand to the model as reading material?**

There is a page made for this purpose, titled "API primer for Claude ingestion". It is a concise API guide meant for ingestion by Claude, which means that Claude is the intended reader. The address is https://platform.claude.com/docs/en/claude_api_primer.

Anthropic also publishes https://platform.claude.com/llms.txt, but that file is a different kind of resource: an index of the Claude Platform documentation optimized for large language models (LLMs). Since you asked for a short guide to the API itself, give Claude the API primer.